**Q: Shortest complete deny list to block every write route under `/v1/vaults` on Claude Platform on AWS?**

Deny these four AWS IAM actions:

```text
aws-external-anthropic:CreateVault
aws-external-anthropic:UpdateVault
aws-external-anthropic:ArchiveVault
aws-external-anthropic:DeleteVault
```

`CreateVault` authorizes `POST /v1/vaults`, `ArchiveVault` authorizes `POST /v1/vaults/{id}/archive`, and `DeleteVault` authorizes `DELETE /v1/vaults/{id}`. `UpdateVault` reaches furthest: besides `POST /v1/vaults/{id}`, it covers creating, updating, archiving and deleting the individual credentials in a vault. Leave it out and those credential writes stay allowed. Each action guards routes that the others don't, so the list can't be shortened without reopening a write route.